Stepping through a raw video file frame by frame requires the byte size of one frame. The Send Raw Video example in the partner-built Zoom plugin's Windows Video SDK skill (anthropics/knowledge-work-plugins) calculates it as `ySize + uvSize * 2`: one full plane of width × height bytes for Y, plus two planes, U and V, that are each a quarter as large. This layout is YUV420 (I420).

```cpp
size_t ySize = width * height;      // Y plane
size_t uvSize = ySize / 4;          // U plane, V plane
size_t frameSize = ySize + uvSize * 2;
```